# Annotated code: routing failed revocation jobs

A background worker that unlinks customers needs a next step for every refusal from the Claude Platform OAuth revocation endpoint (beta, subject to change). This Python function chooses one. `body` is the parsed JSON or `None`, and `target` is the name of the parameter that was sent.

```python
def next_step(status, body, target, hours_since_first_503):
    error = body.get("error") if isinstance(body, dict) else None
    if isinstance(error, str):                        # (1)
        if error == "unauthorized_client":            # (2)
            return "contact_support"
        return "inspect_" + error
    if status == 400:                                 # (3)
        return "fix_request"
    if status == 501:
        return "contact_support"
    if status in (429, 500):
        return "retry_with_backoff"
    if status == 503:                                 # (4)
        if target == "user_profile_id" and hours_since_first_503 > 24:
            return "retry_and_send_each_connection_id"  # (5)
        return "retry_with_new_assertion"
    return "review"
```

1. Status-only refusals might have no JSON body, and a JSON one holds `error` as an object. The string test separates them from named errors.
2. The app isn't set up for the request. The remedy is Anthropic support or your account team.
3. A bare `400` means an overlong parameter and `501` means that Anthropic turned the endpoint off. Neither is retried. `429` signals too many failed requests from your IP address. `500` is a processing failure, which goes to support if it continues.
4. The request stopped partway, and whatever it ended stays ended. Retry with backoff, identical parameters, and a new client assertion (the JWT that authenticates your app). The retry's `revoked_connection_ids` excludes connections ended earlier.
5. `connection_id` retries have no deadline, but `user_profile_id` retries belong within a day. Past that, a retry ends active connections without revoking leftovers, such as OAuth tokens, of connections that the failed request ended. The worker therefore stores each `connection_id` and sends them one by one.